**Linking and billing both work with my test organization. What's left before real customers can connect?**

Publish the app. With Linked billing (beta) on Claude Platform OAuth apps, you first run the flow against a test customer, meaning a second Claude organization of your own, so you can see which organization pays. Until the app is live, only people on its **Test users** list are able to link it. Once you've confirmed in the Claude Console that the test customer is linked and that the charge landed on its account, publishing is the step that lets your actual customers link their Claude organizations to your app.